**Which MCP groups skip the quarterly update**

Keeping a charter and a member list up to date is expected of them, but filing regular reports is not. In the Model Context Protocol (MCP) project, this lighter arrangement belongs to interest groups, the Facilitator-led groups such as Security or Authorization that discuss problems and produce non-binding output. The obligation to report each quarter falls on working groups alone.